**Incident review: a 40 MB body that worked on one endpoint and failed on another**

*What happened.* In this example, a service on the first-party Claude API had been sending 40 MB requests to the Messages endpoint (`POST /v1/messages`) without trouble. A new code path sent a body of similar size to the Sessions API, the beta API that runs stateful Claude Managed Agents sessions. Those calls returned HTTP 413 with the error `request_too_large`.

*Cause.* The maximum request size is set per endpoint, and a 413 `request_too_large` means the request went over it. Messages and Token Counting take up to 128 MB. Sessions, Agents and Environments take up to 32 MB. The service had a single size check written for the Messages figure, so the 40 MB body passed the local check and exceeded the Sessions limit.

*What slowed the diagnosis.* The logs kept status codes but dropped response headers. Three headers would have helped:

- `request-id` identifies one request and is globally unique, for example `req_018EeWyXxfu5pfWkrYcMdjWG`. It is the value to include when contacting support about a specific call.
- `anthropic-workspace-id` names the workspace that the credential resolved to, for example `wrkspc_01AbCdEfGhJkLmNpQrStUvWx`. The API returns it even when that workspace is the organization's default.
- `anthropic-organization-id` names the organization that owns the credential.

Without the workspace value, the team spent time working out whether staging or production credentials had made the failing calls.

*Actions.* The size check now uses 32 MB for Sessions, Agents and Environments and 128 MB for Messages and Token Counting. The logger now records all three headers.